**Changes to the unified Chat and Cowork setting in the compliance feed**

An organization has a setting for the unified Chat and Cowork experience, and switching it leaves a record in the Claude API's compliance activity list, `GET /v1/compliance/activities`. The record can report the setting's state just after the change in `current_value` and just before it in `previous_value`, though either boolean may be absent or null. Turning the setting off yields an `OrgChatCoworkUnifiedDisabled` object of type `org_chat_cowork_unified_disabled`; turning it on yields an `OrgChatCoworkUnifiedEnabled` object of type `org_chat_cowork_unified_enabled`.